**Keeping track of which workspaces belong to a telemetry destination**

Priya runs platform operations at a logistics company and is writing an internal admin tool. Her tool has to show which workspaces are tied to a given telemetry destination, and let a colleague put one on or take one off.

The Claude API's organization endpoints cover this. A telemetry destination has a workspace list, and three operations manage it, all under `/v1/organizations/telemetry_destinations/{destination_id}/workspaces`:

```
GET    /v1/organizations/telemetry_destinations/{destination_id}/workspaces
POST   /v1/organizations/telemetry_destinations/{destination_id}/workspaces/{workspace_id}
DELETE /v1/organizations/telemetry_destinations/{destination_id}/workspaces/{workspace_id}
```

The `GET` request lists the workspaces, newest entry first. The `POST` request adds one workspace, and the `DELETE` request removes one. Priya's tool therefore needs three actions: a view built on the list call, an add button and a remove button. Each of the three takes the destination's ID in the path, and the add and remove calls also take the workspace's ID.